**Can one scale factor cover every Claude model?**

*Our invoice service routes 1075×1520 scans to whichever Claude model is configured. I planned to hard-code a single correction for the returned boxes.*

A single constant will break when the routing crosses resolution tiers. That scan costs 2,145 visual tokens, counted as `⌈width / 28⌉ × ⌈height / 28⌉`. A standard-tier model allows 1,568 tokens, so it shrinks the page to 924×1307 even though both sides are shorter than the 1,568 px edge limit, and its boxes need rescaling to fit your file. A high-resolution-tier model has a 4,784-token budget, leaves the scan at 1075×1520, and returns coordinates that map directly onto the original. Look up the configured model's tier and derive the processed size from that tier's limits.